The work-product header in the practice profile of Anthropic's commercial-legal plugin is prepended to every analysis, memo, review or assessment the plugin generates. For a lawyer or legal professional it is:

`PRIVILEGED & CONFIDENTIAL — ATTORNEY WORK PRODUCT — PREPARED AT THE DIRECTION OF COUNSEL`

For a non-lawyer it is:

`RESEARCH NOTES — NOT LEGAL ADVICE — REVIEW WITH A LICENSED ATTORNEY, SOLICITOR, BARRISTER, OR OTHER AUTHORISED LEGAL PROFESSIONAL IN YOUR JURISDICTION BEFORE ACTING`

It is to be removed from externally facing deliverables (counterparty-facing redlines, stakeholder summaries forwarded outside legal), and the correct marking confirmed for the jurisdiction and matter.